What Claude has learned about a person's writing in Outlook on one computer does not appear on another, and no server copy exists to restore it from. In Claude for Outlook (the Outlook add-in of Claude for M365), this covers three items: the scratchpad, the draft preferences, and the writing style guide. The scratchpad travels with each message the user sends. "Delete what Claude has learned about my writing", under Writing style in settings, removes the three from the device, although it leaves memory notes, saved conversations, and data stored under another user's key.